Origin cards on a coffee roaster's website are filled from importer notes, each detail with a hover tip quoting the note. Lately most tips are empty, although every API call succeeds. The one recent change was a line added to the system prompt: "Return only a JSON object, no other text."

That line is the thing to remove. The tips rely on citations, the Claude API feature enabled with `"citations": {"enabled": true}` on a `document` block. A system or user prompt that demands only JSON is accepted without any error, but the response from `claude-opus-5-6` might then contain few citations or none. This differs from sending `output_config.format` with citations, which returns a 400 error. The roaster should ask for one "field: value" line per detail, such as region and altitude, with the document cited for each line, and build the JSON in its own code.